Admins of a Claude organization can learn by message about several events in their OpenTelemetry export. Some concern people's actions: a new destination appears, or an existing one is altered in where it sends or what it sends. Others concern delivery trouble: span deliveries fail repeatedly, or the Claude API disables a destination. These events are covered by email notifications for telemetry destinations.